"Building AI agents for startups", an article by Anthropic, argues that three capabilities separate agents that get more responsibility from agents that stay stuck handling simple tasks. Those capabilities are modularity, visible decisions and human-in-the-loop design. According to the article, building them takes time and experience, and that is why starting small matters so much.